Before a logistics company's operations manager lets his staff add a document tool to Claude, he wants to know one thing: has anyone confirmed who actually built it? A name on a web page is easy to type, and he would like more than that.

For Docling MCP, the document processing and analysis plugin from the Docling team, the Claude marketplace listing answers this in its developer tier field. The tier shown is Verified. Verified plugins come from developers whose identity Anthropic has verified, so the label concerns who the developer is.

He can check this himself on the page at claude.com/marketplace/plugins/docling-mcp. The "Developer tier" line reads Verified, the "Made by" line names the Docling team, and a "Learn more" link sits next to the explanation of the tier.